With several possible savings on the table for a Claude API agent, the one to tackle before any other is the one that reprices the history resent on every turn. It was the largest single lever on every model and benchmark Anthropic measured, cutting agent-loop cost several-fold at high hit rates, though such figures are directional and not guarantees. After the cost review ends, it remains enabled for good. That first and permanent lever is prompt caching.